When an organization wants to delete its entire Claude Team or Enterprise plan, only one role can make the request: the Primary Owner of the account. An Owner who isn't the Primary Owner can't submit it. The Primary Owner reaches out to Anthropic's Support team, which helps with this organization-level account deletion.